An agent that prepares weekly menus for a catering business produced an odd result, and the developer wants to see what happened during that run. So far he has been scattering print statements through his C# event loop and piecing the story together from logs.

Each Claude Managed Agents (beta) session has a trace that can be viewed on Claude Platform, at a URL built from the session ID. After creating the session with `client.Beta.Sessions.Create` in the Anthropic C# SDK, he prints the link:

```csharp
Console.WriteLine($"Trace: https://platform.claude.com/workspaces/default/agents/sessions/{session.ID}");
```

One part of the address depends on his API key. The `default` segment is right when the key belongs to the Default workspace. If the key is in another workspace, he replaces `default` with that workspace's ID. Logging the link beside each menu job lets him open the matching trace later.